**Release 0.16.0 of self-hosted Claude Managed Agents on GKE**

Release 0.16.0 has a specific cluster version rule on Google Kubernetes Engine (GKE): keep the cluster on GKE 1.35 and hold automatic upgrades. The reason is that GKE can't move a cluster back to an earlier minor version, so a move past 1.35 can't be reversed. The Agent Sandbox add-on that the install uses still needs at least 1.35.2-gke.1269000.